**I have full cluster access. Can I repair our Claude Enterprise MCP tunnel's wrong ID entirely on my own?**

Only if you are also an Owner in claude.ai, which here means the Owner or Primary Owner role. Several parts of the correction happen on the tunnel's page, which an Owner opens from **Organization settings > Tunnels** (https://claude.ai/admin-settings/tunnels).

On the correct tunnel's page, the Owner reads the real domain and ID for you. When your install needs them, the Owner also supplies a connect token or a setup token. If you supplied your own certificate authority (CA) or server certificate, the Owner checks whether the CA appears on that page and adds it when it is missing. The edits to your values or `.env`, the token storage and the deployment are the parts done on your infrastructure.